The setup Job of Anthropic's MCP tunnel Helm chart (Claude Platform research preview) runs the setup component, which obtains the tunnel token and registers a CA in programmatic-access installs. It is a Helm pre-install hook, so `helm install` blocks until the Job completes. Helm removes the Job on its own after a success. If the command fails with a hook error, the troubleshooting topic to read is the one on setup component authentication failures.